Chen maintains an open-source charting library and keeps a REVIEW.md file in the repository for Claude's pull request reviews. Some reviews seemed to ignore it entirely, and he had no way to tell whether the file had been used, so he compared comments against it line by line.

Code Review now reports this itself. Claude Code 2.1.285 (September 29, 2026) improved the Code Review check run to say when a repository's REVIEW.md wasn't applied. The release gave two examples of when that happens: a very large pull request, and a REVIEW.md that is a symbolic link, meaning a pointer to another file. Chen can read the check run first. If it says the file was skipped, those two causes are the places to start looking, though they were listed as examples only.